Designing the database table for stand-in records, a backend developer at a sports ticketing company has to choose a unique key. One key for every record looks tidy but is wrong.

Placeholders in the daily Security posture check (Claude Platform Compliance API) stand in for what the stored Activity Feed events or the endpoint's response lack, and they use two kinds of key. A row 10 placeholder, where the response shows an attestation with no matching stored activity, is keyed on the control and `attested_at` together. Three others are keyed on the control alone:

- Row 9: an accepted-risk activity, with `attestation` `null` and `status` `passed`, `matches_profile`, or `exceeds_baseline`.
- Row 11: a missing `control_failed` attestation.
- Row 15: an attestation that was most likely cleared.

The developer's table therefore needs `attested_at` in the key for row 10 records only.